**Is clearing a spending cap reversible in Managed Agents?**

The answer depends on which resource held the cap. A deployment in the Claude Managed Agents beta accepts a cap again after clearing, and also accepts one if it never had any. A session does not: updating a session can alter or drop its cap, but adding one is possible only in the CreateSession request, so a removed cap cannot be put back on that session. Both caps are set through the field named `budget`.